Several recurring mistakes in Claude Code setups each point to a misused component, as Anthropic described on May 14, 2026. Exploring and editing in one session means subagents are being skipped. Prompting for behavior that should happen automatically is work for hooks. Reusable expertise placed in the CLAUDE.md context file, or everything piled into it, should move to skills. A good setup that stays tribal has not been shared as a plugin. Connecting external tools before the basics work is the MCP server error, and expecting symbol-level code intelligence to be automatic is the language server protocol (LSP) error.